**An unfamiliar model name**

Samira's company routes Claude Code through a gateway that uses its own names for models. She sees a notice about an assumed token count, while her colleague Leo sees a different notice after typing a name too quickly.

Both come from Claude Code not recognizing a model name. For a gateway or custom model ID like Samira's, Claude Code states the context window size, in tokens, that it assumes: `Claude Code doesn't recognize the model "<model>", so it assumes a context window of <N> tokens`. The shorter form is `Model "<model>" isn't recognized · context assumed to be <N> tokens`. Samira compares that number with her model's real window, since the assumed size may need correcting.

For a mistyped name, Claude Code suggests a correction: `Model "<model>" isn't recognized · did you mean "<suggestion>"?`. Leo fixes the spelling.